A freight-booking startup is about to build its first internal dashboard of Claude spending. A teammate has found an older script that calls `/v1/organizations/usage_report/messages` and `/v1/organizations/cost_report` and suggests copying it.

Those two endpoints make up the Usage and Cost API, which reports an organization's historical API usage and cost. It is a legacy API, and it is supported for Claude Console organizations, so the script's approach is still usable if the startup has that kind of organization.

Because the dashboard is a new integration, the API to build on is the Usage and Cost Analytics API. It is in beta, and it reports usage and cost with more grouping and filtering dimensions than the legacy API does. A Claude Console organization calls it with an Admin API key (`sk-ant-admin01-...`) or another Admin API credential.